**Q: Our location data sits in Snowflake and in S3. I'm assuming the Felt Maps plugin for Claude only handles files I upload by hand. Is that so?**

No, uploads are only one route. According to the Felt Maps listing on the Claude marketplace, the Felt MCP server lets Claude query connected databases and storage with spatial SQL, meaning SQL queries that work with geographic data. The listing names five systems: Databricks, Snowflake, BigQuery, PostgreSQL and S3. Both of yours are on that list. Querying is one part of what the listing calls running geospatial analysis end-to-end, and file upload appears there as a separate capability alongside it.